**An engineer at Example Co hits two forks in the key guide**

Example Co buys a product from a platform built on Claude Platform and also happens to have its own Anthropic organization. Its engineer is creating a key for Enterprise Frontier Safeguards (EFS), and the cloud's customer-managed encryption key (CMEK) guide asks for an Anthropic organization ID. The right entry is the platform's ID, not Example Co's. Later the guide says to contact Anthropic, and the engineer writes to the platform company instead. Both rules come from `customer-key-setup.md`, the instructions that the platform provided.